**The limits of delegated administration in Claude Enterprise**

Custom roles on Claude Enterprise plans let an organization hand out administrative work in pieces. An admin permission covers one area, such as Billing, Privacy, or User Management, for members whose role is set to "Custom." Five kinds of work sit outside this system and stay with Owners and Primary Owners, even when a member holds admin permissions.

The first is control over the top built-in roles. Admin permissions can neither grant nor revoke the Owner, Admin, or Primary Owner role. A member with User Management can change member roles, but that permission stops short of these three, and only Owners can manage other Owners.

The second is the developer side of the organization. API key management, workspace settings, and Claude Console administration aren't covered by admin permissions.

Third, two security-related controls remain Owner-only: Compliance API settings and security-key administration.

Sensitivity labels form the fourth group, and they are easy to misplace. The Privacy permission handles items such as retention periods and data exports, so labels can look like part of it. They aren't. Connecting a Microsoft Entra tenant and choosing which labels to block are Owner-only tasks that the Privacy permission doesn't cover.

The fifth is the set of organization-level capability settings. A capability is a built-in Claude feature, such as chat or web search. Which capabilities are enabled for the organization as a whole is governed separately and isn't part of admin permissions, so that decision belongs to Owners and Primary Owners. Custom roles then determine which members get a capability that is already enabled.